Anyone looking for a ready-made Claude agent to build pitchbooks, screen know-your-customer (KYC) files or close the books at month-end has one place that Anthropic points to. On May 5, 2026, the company announced ten agent templates for jobs like these and told firms where to locate them: the financial services marketplace.